The managing partner of an architecture studio doesn't know which Claude plan fits his team or how many seats to buy. Anthropic's buying agent, a simple chat experience built on Claude Managed Agents (beta), is meant for that question. As Carl Johnson of Anthropic described it on September 30, 2026, the agent was deployed where customers were already asking questions: on the Contact Sales and Pricing pages, inside the Claude.ai product, and in Anthropic's emails. The partner opens the chat in one of those places and describes what his team needs. The agent asks a few follow-up questions, then answers his questions about pricing, security and data. After that, it recommends a plan and a seat count.